**Do I have to update my 2025 MCP header to use a tunnel?**

*Our Python service still sends `mcp-client-2025-11-20`. We're about to point it at a private server through an MCP tunnel, and I assume that header is too old.*

It is still accepted. Using MCP tunnels (a Claude Platform research preview that reaches private MCP servers) from the Messages API requires one of three beta headers: `mcp-client-2026-11-21`, `mcp-client-2026-09-15` or `mcp-client-2025-11-20`. Any one meets the requirement. In the Python SDK, it goes in `betas`:

```python
client = anthropic.Anthropic()

response = client.beta.messages.create(
    model="claude-opus-5-6",
    max_tokens=1000,
    messages=[{"role": "user", "content": "Use the hello tool to greet the team."}],
    mcp_servers=[
        {
            "type": "url",
            "url": "https://echo.YOUR_TUNNEL_DOMAIN_HERE/mcp",
            "name": "echo",
        }
    ],
    tools=[{"type": "mcp_toolset", "mcp_server_name": "echo"}],
    betas=["mcp-client-2025-11-20"],
)
```

Make the request in the workspace where the tunnel was created. The Tunnels API has its own separate beta, `mcp-tunnels-2026-06-22`.